Granting or refusing a permission request from a TypeScript Agent SDK hook comes down to a `behavior` of `"allow"` or `"deny"`. A grant optionally carries `updatedInput` and `updatedPermissions`, while a refusal optionally carries `message` and `interrupt`. The object holding `behavior` is named `decision`, and it cannot be omitted from the `hookSpecificOutput` of a `PermissionRequest` hook.

```typescript
{
  hookEventName: "PermissionRequest";
  decision:
    | {
        behavior: "allow";
        updatedInput?: Record<string, unknown>;
        updatedPermissions?: PermissionUpdate[];
      }
    | { behavior: "deny"; message?: string; interrupt?: boolean };
}
```